**Thinking summaries in a streamed response**

Thinking summaries are the text that Claude API thinking blocks carry when `display` is set to `"summarized"` in the `thinking` field. An application can stream them, presenting the summary as it arrives and the answer afterward. Timing varies by model: Claude Opus 5.6 and Claude Sonnet 5.6 deliver each summary only after the reasoning ends, which no request setting alters, and both can still return an empty block. The stream should stay open during that wait. If a client or proxy times out while Claude thinks, reset its timer on every event or raise the timeout.